**Approval dialog still appears after the settings were already used once**

A developer can see gateway-pushed settings take effect in one run and then be asked to approve them when opening an interactive Claude Code session. This happens when the earlier run was non-interactive. With no way to present the dialog, `claude -p`, Agent SDK sessions, and Claude Desktop Code tab sessions apply the Claude apps gateway policy's settings for that single run without saving an approval. The first interactive session afterward is where the developer is asked.